**Why a webhook body cannot supply its own verification key (MCP Events)**

An attacker controls the body of a webhook challenge or delivery, so accepting a public key from it would amount to trust-on-first-use. SEP-3415, the MCP Events extension created 2026-10-05, therefore forbids taking the key for ed25519 `v1a,` signatures from either body and requires an origin that the client has already authenticated. In practice that origin is the one the gateway uses for its MCP connection. Keys are off limits if they come from another origin or arrive via a cross-origin redirect. The same-origin document that holds the usable key is the server's Server Card.